**Grouping Managed Agents threads by workflow run**

To attach threads to the workflow run that made them, a Claude Managed Agents client checks `workflow_run_id`. A run's id in that field means the run created the thread, and `null` means the thread has another origin. Among those others, the name `anthropic.advisor` marks an advisor consultation that just started, while multiagent sessions also spawn subagent threads. All three origins are announced by a single event type, `session.thread_created`.